**Why context and structure improve results**

Better output from Claude Code comes from giving it more to work with. Context can mean asking it to read the files related to a feature. Structure can mean having it plan a solution or think of test cases before it writes code. Results improve as you supply more of both, which is why the best way to use Claude Code is as an effort multiplier.